**I figured I should leave `diagnostics` off my opening request, since there's no earlier response to point to. Is that how Claude's cache diagnostics expects it?**

No, send the object from the start, with a null value. On the first turn of a conversation on the Claude API, include this in the request:

```json
"diagnostics": {"previous_message_id": null}
```

The null opts you in to cache diagnostics, the feature that compares consecutive requests to explain prompt cache misses, without a prior message to compare against. Leaving the object out means the API stores no fingerprint of that request, so the second turn has nothing to match.

On every later turn, set `diagnostics.previous_message_id` to the `id` of the previous response. Turn 2 carries the `id` from turn 1, turn 3 carries the `id` from turn 2, and so on.